To have an agent examine one specific commit instead of the repository's default branch, describe that commit when mounting the repository in Claude Managed Agents (beta). A commit is written as `{"type": "commit", "sha": "..."}`, and a named branch is written as `{"type": "branch", "name": "main"}`. Either object goes in the optional `checkout` field of the `github_repository` resource, as in this Python example:

```python
{
    "type": "github_repository",
    "url": "https://github.com/org/repo",
    "checkout": {"type": "commit", "sha": "..."},
}
```